**Cloud session is waiting on an MCP server's request, but I see no card at claude.ai/code. Where do I answer it?**

You can't answer it there. In a Claude Code cloud session, an MCP elicitation request (a server asking you for something like a value or a sign-in) is answered on a card that appears at claude.ai/code or in the Desktop app's **Code** tab. When no card shows up at claude.ai/code or in that tab, those surfaces give you no way to respond to the request. What you can do is click the stop button, which ends the turn in your own session.